Before a tunnel client can join an MCP tunnel in Claude Enterprise and start receiving requests, it needs a credential that lasts 90, 180, or 365 days. Keeping that access going means asking an Owner (Owner or Primary Owner) to create a fresh one, then swapping it in for the old one yourself. The credential with this job and these three lifetime options is the connect token.